**Self-hosted sandboxes on Kubernetes: the 0.1.0 release of the anthropic-cli sandboxes component**

The `anthropics/anthropic-cli` repository contains a component called sandboxes, and its changelog records version 0.1.0 on 2026-11-06. That release was aimed at teams running Claude Managed Agents self-hosted sandboxes, meaning sandboxes that the team operates itself, with Kubernetes as the target platform.

Version 0.1.0 listed two features. The first added three pieces for running these sandboxes on Kubernetes: a Helm chart, a dispatcher and a sandbox image. Helm is a package manager for Kubernetes, and a chart is the package format that it installs into a cluster. An image is a packaged container filesystem from which containers are started.

The second feature concerned distribution. The release published four artifacts to Google Artifact Registry, Google's hosted store for packages and container images:

- the dispatcher image
- the sandbox image
- the sandbox source image
- the Helm chart

The two lists differ by one item. Three things were named as added (chart, dispatcher, sandbox image), while four were named as published, because the publication entry also covered the sandbox source image. The dispatcher appeared in both entries: it was added as a part of the Kubernetes setup, and it was published in the form of an image.

Both changes belonged to the same version and date, so the Kubernetes pieces for Claude Managed Agents self-hosted sandboxes and their publication to Google Artifact Registry arrived together in sandboxes 0.1.0.